**Editing the seat pool as a Primary Owner**

The seat pool of a billing account is visible to a Primary Owner under **Seats** on the Claude for government Billing page when the organization manages that account. The billing account is the funding pool that pays for organizations in the tenant. To change allocations, the Primary Owner enters the number wanted for each tier and clicks **Save**. The change takes effect immediately, although a save can be refused.